**Glossary: six terms around thinking on Claude Platform**

Thinking is the work Claude does on a problem before it gives an answer, returned in thinking blocks that sit apart from the answer. These terms name features and signals connected to it.

**`agent.thinking`.** One of the session events in Claude Managed Agents. A session emits it to report thinking. It contains no text, so no reasoning can be read from it.

**Extended thinking.** A mode that allots a fixed token budget to thinking. Its status is deprecated, and it is associated with earlier models.

**Progress updates.** Short notes that Claude writes between tool calls, saying what it found and what comes next. An application shows them as a status line while the reasoning itself stays hidden.

**Resumable Messages.** A beta feature with which Claude continues the same reasoning in another request. It is relevant when long thinking exhausts `max_tokens` before the answer starts.

**Thinking block clearing.** The feature that frees the space taken by old reasoning. The need arises because thinking blocks from earlier turns stay in the conversation and count as input.

**Thinking titles.** A short status line for display while Claude thinks.

Two pairs are easy to confuse. Thinking titles and progress updates are both status lines, but a title belongs to the time Claude spends thinking, and a progress update appears between tool calls. Resumable Messages and thinking block clearing both respond to a shortage of tokens, but the first concerns a response that reached `max_tokens`, and the second concerns the input that earlier thinking occupies.